"What keywords is Adidas ranking for?" is a question about one brand's keyword rankings, and "Show me Nike's traffic sources breakdown" is a request to see where another brand's traffic comes from. Both appear as sample prompts in the Claude marketplace listing for the Similarweb plugin, which offers them to show the kind of thing a user can ask of Similarweb's market intelligence data.